When a Claude Enterprise organization wants to get rid of one of its RBAC Groups programmatically, it makes a DELETE request to `/v1/organizations/rbac_groups/{rbac_group_id}`, putting the group's ID in place of `{rbac_group_id}`. That request is the Claude API's beta Delete RBAC Group endpoint. Organizations outside Claude Enterprise do not have access to it. The call also does not work for groups whose source type is `"scim"`, meaning an identity provider provisioned them, for as long as a directory stays connected.